Ask Claude, the question panel for administrators in the Claude for Government admin portal, doesn't use the organization's credits. An administrator can ask Claude in this panel what a setting does, or which members are near a usage limit, and the organization's credits aren't spent on those questions.